**Reproducing the Console's "Failed last check" label in our own tooling**

*I pull EFS storage destinations from the Admin API. The one flagged in the Console comes back as `active`. Is the API out of sync?*

Both are reporting the same state. **Failed last check** is the Claude Console's label for an Enterprise Frontier Safeguards (EFS, beta) customer-owned bucket whose most recent check didn't pass. For an Amazon S3 bucket, the Admin API has no `status.type` value of its own for that label.

Derive it from two fields of `status`: the type is `available` or `active`, and `healthy` is `false`. Your destination should show `active` with `healthy` set to `false`. Leave `draining` out of the rule, since a **Draining** bucket keeps that label even when it fails a check.